**Hi, new to this! Does Claude only answer in a Slack channel when someone tags it, or is that something we can change?**

You can change it for each channel. In Claude Tag, the setting is called **How Claude participates**, and it determines whether Claude replies in the channel when nobody has @-mentioned it.

It sits on the channel's Configure page on claude.ai. To get there, click **Configure** in the footer of any reply Claude has posted in the channel, or send `@Claude !configure` in the channel and follow the link Claude returns. Channel members can make changes on that page unless an admin has restricted editing.